Oral historians have 700,000 words of interview transcripts, and a developer wants to put all of it in one request so that the model can trace a family across interviews. His rule of thumb says a million tokens holds about 750,000 words.

Claude Fable 5.2, Claude Opus 5.6, Claude Sonnet 5.6 and Claude Haiku 5.5 each have a context window of 1M tokens, but the rule of thumb is out of date for them. The current tokenizer, introduced with Claude Opus 4.7, fits roughly 555k words, or 2.5M Unicode characters, into 1M tokens. The 750k figure describes models from before that change, where 200k tokens is roughly 150k words.

By the current estimate, 700,000 words is too much for a single window. The collection has to be trimmed or divided across requests.